A facilities director reads email between meetings and needs the outcome of a contract review in a form he can take in before hitting reply. His lawyer wants a fixed shape to send every time.

The stakeholder-summary skill in the commercial-legal plugin of Anthropic's claude-for-legal repository enforces one, with four parts and a total under 200 words:

1. One paragraph giving the verdict and what the agreement is, in business terms and plain English.
2. One paragraph for the catch, defined as the thing the stakeholder would be surprised by later if nobody told them now.
3. A checklist of 2-3 items covering what the stakeholder actually needs to do.
4. A one-line close with approval timing.

The skill describes this as the quick read before the stakeholder replies; the full review memo holds the remaining detail.